`call_tool`, the Python MCP SDK (2.4.0 or higher) client method that runs a tool on a Model Context Protocol server, reports failure in two ways. If the tool itself fails, the method returns normally with `is_error` set on the result. If the call doesn't go through, for example because the server rejects it or the connection closes, it raises `MCPError`. The 2026-07-28 MCP client tutorial returns both to Claude as a failed tool result so Claude can correct itself and try again. A result that doesn't match the tool's output schema raises a different error, which ends the query.

```python
try:
    result = await self.client.call_tool(tool_use.name, tool_use.input)
except MCPError as error:
    ...  # tool_result with "is_error": True
```